**Q: Voice assistant on Claude, needs to feel snappy. Any reference build, and what handles the audio?**

The Claude Cookbook at platform.claude.com/cookbook has one: "Low latency voice assistant with ElevenLabs", written by Adriaan Engelbrecht, dated November 2025, and filed under Integrations. In this build, ElevenLabs handles audio in both directions. It provides speech-to-text, which turns the user's speech into text, and text-to-speech, which turns text into spoken audio. Claude is combined with those two ElevenLabs capabilities to form the assistant. Low latency is the stated goal of the recipe, so it targets the responsiveness you're asking for.